**Launch checklist for a Claude-powered support chat**

Bringing a Claude agent into a customer support workflow has two parts: an API wrapper around the chatbot code, and a web interface through which customers reach the agent. The items below are grouped by part.

**API wrapper**

- The chatbot code is exposed as an HTTP service. Flask or FastAPI can be used for this, though they are examples and not the only choices.
- The service accepts what the user typed and returns the Assistant's reply. Returning the reply in its entirety is one possible design.
- Caching has been considered. It can make responses quicker and spare the service from unnecessary API calls.
- Conversation context survives a customer's absence. Someone who leaves the page and comes back should be able to continue the same conversation.

**Web interface**

- The UI is user-friendly and connects to the Claude-powered agent.

**Streaming, if replies may be long**

Streaming shows an answer piece by piece while it is generated. It touches both parts of the system and has four steps:

1. Call the Anthropic Streaming API so that responses arrive as a stream.
2. Prepare the front end to receive chunks of text.
3. Render every chunk on arrival, which gives the appearance of real-time typing.
4. Store the complete response, so that a customer who navigates away can still read it after returning.

Step 4 and the context item both deal with a returning customer, but they are checked separately. The first preserves one finished answer for viewing, and the second preserves the continuity of the conversation.